One member with an email address outside the verified domains is enough to keep an organization from joining a Claude parent organization, the entity that holds shared single sign-on (SSO) settings. Already belonging to a different parent blocks it too. Beyond that, the inviting Team or Enterprise organization needs verified domains in its own parent, and the invited side needs approval from its Admin if it is a Claude Console organization or its Owner if it is a Claude organization. These are the conditions for using Merge Organizations.